Suppose the header of your storage setup file names one AWS region and you typed a different one into the Claude Console. For Enterprise Frontier Safeguards (beta) customer-owned storage, which holds Sealed Safety Data in your own Amazon S3 bucket, build everything in the region that you typed. The choice of file is also fixed when the bucket is new: use only the one that creates seven IAM roles, which you get from the **Connect storage** dialog, the same place where the region was entered.